**An agent that returns to its old model after an infrastructure run**

On Monday an engineer moves a Claude Managed Agents (beta) agent to a newer Claude model with an SDK call. On Tuesday a colleague rolls out an unrelated infrastructure change, and the agent is on its previous model again. The agent's resource definition still named the old model, so the rollout restored it. The lasting fix is to put the new `model` object (the ID and chosen settings) in that resource. This is how the Terraform provider behaves on each `terraform apply`.